A personal trainer misses sales because prospects message while he is on the gym floor, often with a voice note or a photo, and lose interest by evening. ChatPlace's second product, AI Agent, handles Instagram DMs and comments in the creator's documented voice. According to Anthropic's case study of ChatPlace, it reads text, voice messages, images, videos and forwarded content. It qualifies leads against the creator's actual products and pricing, re-engages conversations that go quiet, books meetings in Google Calendar, passes lead data into CRMs (customer relationship management systems) and processes payments. The full sales loop closes without the creator needing to be online.